The Benchling integration in Claude can be used for recommendations and for portfolio insights. A recommendations prompt reads: "Based on our last three in vivo results in Benchling and recent FDA guidance, what should we test next?" A portfolio insights prompt reads: "Aggregate results from our top five Benchling programs and highlight which ones are showing the strongest early efficacy signals compared with industry benchmarks."